A podcast studio has one agent that drafts show notes. For a single special episode the producer wants different instructions, and the developer's habit has been to make a near-copy of the whole agent for each exception like this.

In Claude Managed Agents, the `model`, the `system` prompt and the `tools` are set on the agent object. With the TypeScript SDK the lasting configuration looks like this:

```typescript
const agent = await client.beta.agents.create({
  name: "Show Notes Writer",
  model: "claude-opus-5-6",
  system: "You draft show notes for podcast episodes.",
});
```

A one-time variation does not need a copy. A session can override `model`, `system` and `tools` by using the `agent_with_overrides` form of its `agent` field in `client.beta.sessions.create`. The override holds for that session only, so it suits the special episode. The session still needs the existing agent, so `agents.create()` comes first.